**Could I keep every other thinking block? Seems like a fair compromise between size and reasoning.**

That pattern breaks the chain. On Claude models with preserved thinking, such as Claude Opus 5.5, each thinking block records which block it was produced after. Remove one in between and the blocks after the gap become invalid. Skipping only some of the empty-looking blocks causes the same damage.

Three omissions work: the oldest blocks, the newest blocks, or all of them. Whichever you pick, Claude loses the reasoning you omit, and an omitted block must stay out of later requests. Adjacent thinking blocks in one turn go together or not at all, and a turn with an open tool call should still have its thinking sent back.